**After I `@`-mentioned a file in Claude Code, I got this instead of its contents. What does it mean?**

```text
Referenced <path> (not read: could not be examined)
```

Claude Code couldn't determine where that path leads. One possible cause is symlinks that form a loop.

When this happens, Claude is told to read the path using its file tools. That second attempt can work if Claude Code merely ran out of time while examining the path. If the symlinks on the path truly don't resolve, the file-tool read is refused as well.

In that case you have two fixes: repair the link on disk, or `@`-mention the file again using a path that does resolve.